A strategy lead wonders how much of an AI-written memo she would actually keep, and whether it saves real time. Daniel Jacobson, Director of Product Management for Developer Products at HubSpot, gave figures from drafting strategy memos and decision docs in Claude Cowork. He said the first output is usually 60 to 70% of the final shape. Most of his revision goes into sharpening claims, cutting hedge language, and adding "the spiky take only I can write." For Jacobson, the gain is not that AI writes his document. It is that the time from idea to reviewable draft collapsed from two hours to twenty minutes.